Past usage stays where it was first filed when an Enterprise organization switches the new unified Claude experience, which brings chat and Cowork together, on or off. A member's activity from before their first day of access is still found under Chat or Cowork. Switching the experience off sends only new activity back to those two lines. Whatever the member did between gaining access and the switch-off continues to carry the label Chat and Cowork unified.